**A failed pushed authorization request in Linked billing (Claude Platform, beta)**

The pushed authorization request is the step from which a Linked billing approval starts, ahead of sending the customer's browser to approve your OAuth app. That approval connects the customer's Claude organization to one of your user profiles so that you can bill Claude API requests to it. If the pushed authorization request fails, don't redirect the browser.